**Length limits on `instructions` and `model`**

`instructions` and `model` each have a maximum length in the Claude Tag API (beta, Claude Enterprise only). `instructions`, the standing guidance that Claude reads in every session, takes at most 8,192 characters, and the count happens after leading and trailing white space is trimmed. `model`, the default model for new and running sessions, takes at most 128 characters.